Branch B of the smb-onboard example, in Anthropic's Small Business plugin, covers an owner whose tool has no Cowork connector. The made-up owner, Dev, runs a design studio and uses Pipedrive as a CRM (customer relationship management tool). Claude says there is no Pipedrive connector yet and offers two routes. One is a connection through Zapier, about ten minutes of setup, after which lead scoring and drafted follow-ups work from inside Pipedrive. The other is a CSV export of leads whenever Dev wants a call list.